An RSA private key, unencrypted and PEM-formatted, is what Claude Tag needs to authenticate through the RFC 7523 flow. Using it, Claude Tag produces an RS256-signed JSON Web Token, exchanges that for an access token, and attaches the result as the `Authorization` header. In the beta Claude Tag API, available only to Claude Enterprise organizations, this is the `oauth2_jwt_bearer` credential type, and the key is supplied in its `private_key` field. That field is required and secret, so responses leave it out of `auth`.